**The `web_search` and `web_fetch` entries of `configs`**

`configs` on the `agent_toolset_20260401` toolset holds per-tool entries in Claude Managed Agents (beta header `managed-agents-2026-04-01`). The `web_search` and `web_fetch` entries accept `enabled` and `permission_policy`, and four web settings besides:

| Setting | `web_search` | `web_fetch` |
| --- | --- | --- |
| `allowed_domains` (the only hosts the tool can reach) | yes | yes |
| `blocked_domains` (hosts the tool cannot reach) | yes | yes |
| `max_content_tokens` (cap on fetched content) | no | yes |
| `user_location` (localized results) | yes | no |

A single entry sets at most one of the two domain lists.